**Q: We archived the tunnel once we suspected a breach, so the token is dead. I figure we're finished and can spin up a replacement. Am I missing something?**

Three steps remain for an MCP tunnel on Claude Platform (research preview) after the archive.

1. Report the suspected compromise to Anthropic support.
2. Provision a fresh tunnel, and rotate any OAuth tokens that the affected MCP servers issued. Those downstream credentials are separate from the tunnel token that archiving invalidated.
3. Inspect the logs from the proxy, cloudflared and the MCP servers for the window in which you suspect the compromise happened.

Hold the new tunnel offline until that log review is complete.